**Q: What's the difference between updating and installing Claude Code from the CLI? I may need one exact version rather than the newest.**

They are two separate commands. `claude update` moves Claude Code to the latest version. `claude install [version]` installs or reinstalls the native binary, and it is the one that lets you pick what you get. Its version argument can be a number like `2.1.118`, or one of the words `stable` or `latest`.

```bash
claude update
claude install 2.1.118
claude install stable
```

For an exact version, pass its number to `claude install`. The same command covers reinstalling the native binary. When you simply want the newest release, `claude update` does the job.